Returning to the Enterprise Frontier Safeguards (EFS) beta can require a fresh workspace. For organizations on Claude Models on Google Cloud (Anthropic managed), the route back is a new workspace created on the **Enterprise Frontier Safeguards** card in the Claude Console. This applies after a workspace was taken off its customer-owned bucket, and so off EFS, by choosing the card for Legacy Zero Data Retention, labeled **Legacy ZDR**.